**`tunnel-gateway` `v1.0.0` and `tunnel-client` `v0.4.9`: available platforms**

`tunnel-gateway` `v1.0.0` was the proxy image and `tunnel-client` `v0.4.9` was the tunnel client image in release 3.0.0 of the MCP tunnel stack for Claude Enterprise, which Anthropic released on December 15, 2026. Two platforms were listed for them, `linux/amd64` and `linux/arm64`, and the list applied to both images alike.